Asking an administrator is the right move for anyone whose organization installed the Claude Desktop app and who wants its coding features to run on Google Cloud's Agent Platform, the service once named Vertex AI. A person who installed the app on their own takes another route: the single-machine setup steps, in which the Agent Platform connection and model values are entered. Both routes apply to the **Code** tab of the Claude Desktop app, which does not follow the ordinary Claude Code setup for Agent Platform.